**Q: Spot tools in the CoinDesk connector for Claude: how many, and what are they called?**

Six. The CoinDesk Data & Indices Connector, listed in the Claude marketplace as "CoinDesk", has these tools for spot markets, all beginning with the prefix `fetch_spot_`:

- `fetch_spot_instruments`
- `fetch_spot_tick`
- `fetch_spot_ohlcv`
- `fetch_spot_orderbook`
- `fetch_spot_trades`
- `fetch_spot_toplist`

The abbreviation OHLCV in the third name is the usual market-data shorthand for open, high, low, close and volume. One of the six, `fetch_spot_toplist`, has no counterpart elsewhere in the connector: the index, futures and options groups include no toplist tool.